An `owner/repo#123` issue link in Claude Code takes its host from your own repository. Claude Code identifies that repository from your git remote and builds the link for its host, not for the repository that the reference names. For example, with a remote on gitlab.com, the reference links to `https://gitlab.com/owner/repo/-/issues/123`, whichever host the named repository actually lives on.